**How to get tau2-bench ready for the Picking the Right Model sweep**

The Picking the Right Model workshop, held at the Code with Claude conference, ships a Claude Code skill called eval-audit-and-sweep in the GitHub repository anthropics/cwc-workshops. A sweep, in this skill's sense, runs one evaluation across several models and inference settings to compare them. When the evaluation is Sierra's `tau2-bench`, the skill reads `references/tau2-bench.md` together with its general guide, `sweep.md`. The tau2-bench file turns the generic advice into concrete steps for that harness and for the workshop demo, and it leaves the general method as it is.

**Step 1: Install.** The reference takes for granted that tau2-bench is installed and that a 1-task smoke test passes. If that is not yet true, follow the workshop's `TAU_BENCH_SETUP.md`, or use the short version in a fresh Python 3.12+ venv:

```bash
git clone https://github.com/sierra-research/tau2-bench
cd tau2-bench
pip install -e .
```

Then put `ANTHROPIC_API_KEY` in `.env`.

**Step 2: Add the extra packages.** On Python 3.13, install `audioop-lts`; without it, every `tau2 run` crashes in `voice.utils.audio_preprocessing`. The script that plots sweep results needs `matplotlib`, which tau2 does not list among its dependencies.

```bash
pip install audioop-lts   # Python 3.13
pip install matplotlib    # for the plotter
```

**Step 3: Select the tasks.** The workshop demo saves time by skipping the full set of 50 airline tasks. It runs 20 of them, stratified by difficulty and ranked by the Haiku baseline pass rate across 3 trials. Give the list to tau2 through `--task-ids`:

```
0 1 2 6 8 9 10 11 14 15 16 17 18 19 20 22 31 33 41 42
```